**Q: Can I save an effort level from code in the TypeScript Claude Agent SDK, or is typing `/effort` the only way to make it stick?**

You can save it from code. Version 0.3.277 of the TypeScript Claude Agent SDK added `'userSettings'` as a source for `updateSettings()`. An `effortLevel` written through that source is saved the same way the `/effort` command saves it, which means it is stored for the session's current model.

Note the limit on what it takes. The `'userSettings'` source accepts only `effortLevel`, so it isn't a general route for editing user settings. If you were hoping to write other keys through `updateSettings()` with this source, it does not accept them.